A production analyst compiles downtime each morning. A grinder's stoppage was logged by the shop-floor system and was also written up in a diagnosis, and she fears it will appear twice.

The `breakdown-to-next-report` skill in Anthropic's Claude for Manufacturing plugin treats the diagnosis record and the MES (manufacturing execution system) downtime row as descriptions of the same stoppage. It matches them on asset plus start time: the same `asset_id`, and `started_at` within the same shift. The report then carries one row for the stoppage, with the diagnosis fields attached to it. If no MES row matches, the output says so, and the diagnosis record stands alone as the row. In either case the grinder's stoppage occupies a single row in the downtime log.